A motion designer wants his background to brighten while the mouse button is down and then ease off. His first idea is a flag in the plugin's JavaScript and a timer to reset it. A Claude Code mod that animates the Desktop app's Code tab backdrop with `Shader` (Claude Code v2.1.326 or later) can skip that state. In the TypeScript shader file, which colors each pixel on the GPU, `pointer.down * (1 - pointer.gone)` is `1` during a press and then fades:

```typescript
for (const pointer of pointers) {
  light = max(light, pointer.down * (1 - pointer.gone))
}
```

For a ripple timed from the press, he checks every pointer in the loop for `down` at `1` and reads its `age`, the seconds since the press. Looking only at the first entry isn't reliable, because a press arrives as a new pointer and isn't always first in `pointers`.